A deployment template at an esports-statistics company assumes that every AWS region has a geography-level routing option for Claude. The company is adding servers in Seoul and Calgary, and the developer cannot find such an option for either on Claude in Amazon Bedrock.

For the Messages API, both regions offer only the global endpoint type, which routes dynamically across all available regions with no pricing premium. Ten regions are global-only:

- `af-south-1` (Cape Town)
- `ap-northeast-2` (Seoul)
- `ap-south-1` (Mumbai)
- `ap-south-2` (Hyderabad)
- `ap-southeast-1` (Singapore)
- `ap-southeast-3` (Jakarta)
- `ca-west-1` (Calgary)
- `il-central-1` (Tel Aviv)
- `me-central-1` (UAE)
- `sa-east-1` (São Paulo)

None of them lists a US, EU, JP or AU type or "In-region only" routing, so the template should use the global endpoint there.